A cyclist crossing a continent checks in with a trip-diary app every evening. The app condensed the first month into a summary, and by the third month the conversation is long again. Its developer worries that the trick works only once per chat.

It can be repeated. Compaction on demand, a beta feature of the Claude API, has Claude write a summary on the server when the application asks, and the returned compaction block goes first in `messages`. A conversation that already starts with such a block can be compacted again when it grows long again.

The app decides when, as it did the first time, by sending a request with the `compact-2026-09-04` beta header and the top-level `compaction` parameter. The block that comes back takes the place of the messages it summarizes, which keeps the active context small through the rest of the ride.